**I heard threaded requests to Claude are supposed to be stripped down. Does that go for the very first one too?**

No, the slim requests come later. The first request of a message thread (a Messages API beta, header `message-threads-2026-08-12`) is the same request that you would send with no thread at all: the full `messages` list, your `system` prompt and your `tools`. The one addition to the body is this field:

```json
"thread": {"type": "create"}
```

The API then stores the conversation, Claude's reply included, under the `id` of the response. Hold on to that `id`, because the next request names it in order to continue the thread. From that second request on, you send only new messages and leave `system` and `tools` out.